A bike-shop chain's stock assistant must reach the supplier's remote tool server, which refuses callers who haven't signed in through OAuth. The developer has an access token and is unsure where in the request it belongs.

The MCP connector, a beta feature of the Messages API that links Claude to remote Model Context Protocol (MCP) servers without a separate client, has a field for it. Each server's entry in `mcp_servers` accepts `authorization_token`, and its value is the access token:

```json
{
  "mcp_servers": [
    {
      "type": "url",
      "url": "https://mcp.example1.com/sse",
      "name": "supplier",
      "authorization_token": "YOUR_ACCESS_TOKEN_HERE"
    }
  ],
  "tools": [{"type": "mcp_toolset", "mcp_server_name": "supplier"}]
}
```

The request also needs one MCP beta header that the platform accepts, such as `mcp-client-2026-11-21`, in `anthropic-beta`. The shop's backend completes the OAuth flow before the call and refreshes the token as needed.